**Q: I ran `/code-review` in Claude Code on Opus 5.5 and it ignored some old bugs right next to my change. Is it broken?**

No, that is the default. Below `max` effort on Fable models and on Claude Opus 5.5 or later, `/code-review` hides two kinds of findings: pre-existing bugs (already in the codebase and left as they were by your change) and nits (minor issues, such as a misleading log message). Either kind still appears if Claude marks it as a security problem or a violation of your `REVIEW.md`.

The default applies in the terminal, from Claude Code v2.1.347 with `claude -p` and the Agent SDK, and from v2.1.348 in the VS Code extension, the desktop app and cloud sessions. To see the hidden findings, run `/code-review --include-nits --include-pre-existing`.